Any in-house counsel looking for outside counsel on a specific matter can use TopCounsel, a Claude MCP connector that draws on The L Suite's proprietary dataset and ranking algorithm. Members of The L Suite, an in-house counsel community, can also link Claude to the Braintrust member platform through a second connector, Lloyd. For searching, from inside Claude, a curated library of legal AI skills authored by practicing lawyers, in-house counsel and legal technologists, the connector is Lawve AI.